Two weeks are blocked out on a film festival's engineering calendar for rewriting the code that starts agent sessions. The scheduling agent has been running in containers that Anthropic operates, and the team now wants its tools to run on the festival's own server.

Most of that time can be released. In Claude Managed Agents, a session points at a self-hosted environment exactly as it points at a cloud one, with `environment_id=env_...`, so the session code only needs the new environment's ID.

The real work is elsewhere. After creating an environment with `config: {type: "self_hosted"}`, the team adds two things. The first is an environment key, generated on the environment's Console page and set as `ANTHROPIC_ENVIRONMENT_KEY`. The second is a worker that they run themselves to fetch work and execute tools: `EnvironmentWorker.run()` in the SDK, which is the primary path, or `ant beta:worker poll` in the CLI.